Attaching persistent documents to a session is only part of the setup in Claude Managed Agents. The agent also needs a way to open and change them, and for a memory store (beta) mounted as a sandbox directory, that way is its ordinary filesystem file tools. On Amazon Bedrock no directory is mounted, and service-run memory tools provide access instead. Wherever the mounted directory is used, check one thing in the agent's definition: the agent toolset must have been enabled at agent creation.